Does a Claude API client need its own retry loop for a 500 or a rate limit? With an Anthropic SDK, 429 and 5xx responses are already retried automatically using exponential backoff, twice by default. Retrying does not clear a 429 caused by a monthly spend cap. A batch job that should tolerate more failed attempts, or an interactive tool that should give up sooner, customizes the count through `max_retries`.